A QA engineer at a language-learning startup is filling in a request template in his API testing tool. The request clears out the saved memories left by a test run, and two header fields are still blank because he doesn't know which dated values to type.

He is calling Delete a Memory Store, a beta endpoint of the Claude API at `DELETE /v1/memory_stores/{memory_store_id}`. Its example requests send this pair of headers together:

```
anthropic-version: 2026-10-21
anthropic-beta: agent-memory-2026-07-22
```

The two dates differ, so they are easy to swap by mistake: `2026-10-21` is the version value, and `agent-memory-2026-07-22` is the beta value. The same pair appears in the examples for the Claude API, Claude Platform on AWS and Google Cloud (Anthropic managed). He should aim the template only at disposable test stores, since a deletion also removes all memories and memory versions and is irreversible.